CNIL, France's data protection authority (DPA), is listed with the feed `https://www.cnil.fr/en/rss.xml` for decisions, guidance and sanctions in the Regulatory Source Catalog of reg-feed-watcher, a skill in Anthropic's claude-for-legal regulatory-legal plugin. Third-party indexes suggest that the feed exists, so the catalog says to verify it before relying on it. Germany's federal DPA, the BfDI, appears as an HTML page with no public RSS located. The EDPS, the DPA for EU institutions, appears as HTML with an RSS option. URLs were checked in May 2026.